**Memory stores as a mirror of product structure and lifecycle**

Memory stores in Claude Managed Agents (beta) are collections of text documents that persist across sessions, and they can be laid out to match how a product is organized. You might create one for each end user, each team, or each project, and every session still runs the same agent configuration. Separation also gives memory an independent lifecycle: a store can outlive any single session, and it can be archived on a schedule chosen for that store alone.